# Decision guide: choosing a Claude API Organization endpoint for Academy progress or telemetry workspaces

Paths for the Claude API's Organization endpoints begin with `/v1/organizations`. The questions below match three administrative needs to the right call. Two of them concern telemetry destinations, meaning OpenTelemetry destinations registered for the organization, and a destination's workspace list.

**Do you want to see how members are progressing in Claude Academy courses?** Use List Academy Enrollments.

```
GET /v1/organizations/academy/enrollments
```

This returns the Academy Enrollments belonging to members of the organization. One enrollment covers one member and one Claude Academy course, and it shows that member's progress in the course. The path contains no ID to fill in.

**Should one workspace come off a telemetry destination's workspace list?** Send Remove a Telemetry Destination Workspace.

```
DELETE /v1/organizations/telemetry_destinations/{destination_id}/workspaces/{workspace_id}
```

Two IDs go in the path, the destination's first and the workspace's last. The call drops that single workspace from the list. Deleting the destination itself, along with its workspace list, is the job of a different endpoint, Delete a Telemetry Destination, whose path stops at `{destination_id}`.

**Are you unsure which workspaces a destination's list holds?** Check with List Telemetry Destination Workspaces.

```
GET /v1/organizations/telemetry_destinations/{destination_id}/workspaces
```

Only the destination's ID is needed in the path. The workspaces on that destination's list are ordered so that the newest entry appears first.